Code that reloads Claude API request parameters from raw JSON reads best when its purpose is visible at the call site. The general-purpose `param.Override[T](any)` in the Anthropic Go SDK asks for an explicit `T` and is not the recommended tool here. The recommended function skips the type parameter and signals the round trip directly. Found in `github.com/anthropics/anthropic-sdk-go/v2/packages/param` and available from v1.20.0 onward, it is `param.SetJSON`.